Inside `agents/`, a developer on a ferry-ticketing app wants to keep the sandbox definition beside the agent that uses it, but worries the file will be mistaken for an agent.

`ant apply` decides which kind of Claude API resource a file describes from the first of three signals that matches:

1. A top-level `type` field in the file.
2. The directory the file sits directly in: `agents/`, `environments/`, `memory_stores/`, `deployments/` or `vaults/`.
3. A file name beginning with the kind, such as `environment_staging.md`. Vaults are excluded from this rule.

Order settles the developer's question. Naming the file `agents/environment_staging.md` is not enough, since the directory outranks the name and the file is read as an agent. A top-level `type` field outranks the directory, so declaring the kind there works, as does moving the file into `environments/`.